A virtual assistant named Kwame sets up software for the consultants he supports. One of them asks exactly which kinds of records Claude could add to her business account if she connected it.

The Bonsai plugin for Claude lists its tools by name, and thirteen of them begin with `create_`:

```
create_comment
create_company
create_contact
create_deal
create_doc
create_invoice
create_invoice_item
create_note
create_note_link
create_project
create_project_budget
create_task
create_time_entry
```

Bonsai is a CRM and business tool for freelancers, solopreneurs and consultants. Kwame can tell his client that the names cover comments, companies, contacts, deals, docs, invoices and invoice items, notes and note links, projects and project budgets, tasks, and time entries. She would not type these names herself in Bonsai's examples, which are plain requests such as "Add a $12,000 deal for Acme."